**Worked Example: Combining Contractor Payments Before Testing the Threshold**

The year-end 1099 example for the tax-season-organizer skill, part of Anthropic's Small Business plugin, uses sample data for tax year 2024. It treats Form 1099-NEC as required for any contractor paid USD 600 or more for services, and it applies that test only after adding up what each payee received through QuickBooks and PayPal. Four of its sample payees show how the arithmetic works.

| Payee | QuickBooks | PayPal | Total |
|---|---|---|---|
| Jenna Torres | USD 8,400 | USD 1,200 | USD 9,600 |
| Northwind Design | — | USD 2,100 | USD 2,100 |
| Bob Nguyen | USD 550 | USD 480 | USD 1,030 |
| FedEx | USD 320 | — | USD 320 |

**Jenna Torres** appears in QuickBooks by name and in PayPal as jenna.torres@email.com. The email address is matched to the vendor name, so the two amounts become a single total of USD 9,600, and a 1099-NEC is required.

**Northwind Design** has no QuickBooks record and was paid only through PayPal. It still gets its own row and, at USD 2,100, needs a 1099-NEC.

**Bob Nguyen** is the case in which aggregation changes the outcome. Neither USD 550 nor USD 480 reaches USD 600, and QuickBooks does not mark him as 1099 eligible. Added together, the payments come to USD 1,030, so he is flagged as requiring a 1099-NEC.

**FedEx** was paid USD 320, which falls under the threshold. The example marks it not required and notes that goods and shipping payments are exempt.

The resulting list is prepared for an accountant's review and is labeled as not being tax advice.